**Q: There are two URL fields on a Managed Agents OAuth credential in Java. It's all Slack, so I put `https://mcp.slack.com/mcp` in both. Correct?**

No, they point to different places and live on different builders. When you add an MCP OAuth credential to a vault (the beta Claude Managed Agents store for MCP credentials), `mcpServerUrl` on `BetaManagedAgentsMcpOAuthCreateParams` is the MCP server itself. `tokenEndpoint` on `BetaManagedAgentsMcpOAuthRefreshParams` is the OAuth token endpoint. For Slack the server is `https://mcp.slack.com/mcp` and the token endpoint is `https://slack.com/api/oauth.v2.access`.

```java
var auth = BetaManagedAgentsMcpOAuthCreateParams.builder()
    .mcpServerUrl("https://mcp.slack.com/mcp")
    .accessToken("xoxp-...")
    .expiresAt(OffsetDateTime.parse("2026-04-15T00:00:00Z"))
    .refresh(BetaManagedAgentsMcpOAuthRefreshParams.builder()
        .tokenEndpoint("https://slack.com/api/oauth.v2.access")
        .clientId("1234567890.0987654321")
        .scope("channels:read chat:write")
        .refreshToken("xoxe-1-...")
        .clientSecretPostTokenEndpointAuth("abc123...")
        .build())
    .build();
```

Keep your `mcpServerUrl` value and change only `tokenEndpoint`.